**MCP authorization extensions**

MCP authorization extensions define additional authorization mechanisms beyond the core Model Context Protocol. The 2026-07-28 authorization specification gives them four properties: they are optional, additive, composable and versioned independently. Several such extensions exist, and the list of supported ones is kept in the MCP Authorization Extensions repository at https://github.com/modelcontextprotocol/ext-auth.